**How contact-actions translates seller phrases into filters**

The Common Room plugin's contact-actions skill maps what a seller says to what Claude filters on. "visited the pricing page this week" means contact web visits to /pricing in the last 7 days. "high intent" means lead score percentile, intent topics or the workspace's intent score. "attended the webinar" means activity type and date, or the segment the list was saved to. "at ICP accounts" means organization filters for the ICP, that is, who the company sells to. For an ambiguous signal like "engaged contacts", Claude proposes a concrete filter and confirms it.